**If I only have the agent fetch URLs, can it still alter anything out there?**

*We enabled `unrestricted` networking in Claude Managed Agents for what I consider a read-only job.*

It can. On some sites, a request that merely fetches a URL changes data. Beyond that, `unrestricted` networking in a Managed Agents (beta) cloud environment has no read-only limit: the `bash` tool can send any request, so the agent is able to post data, submit forms, call APIs and run scripts that modify data on external sites.

The agent also acts on your behalf. Its actions can violate a site's terms of service, or create accounts and records there. If you can name the sites, `limited` networking with an explicit host list reduces these risks.